**Claude Code 2.1.327 on Windows: finding PowerShell at start-up**

Claude Code 2.1.327 (November 17, 2026) improved start-up time on Windows machines that have no Git Bash and no `pwsh` on PATH. It did so by checking PowerShell's standard install locations at once. The change had a side effect on which executable is chosen: the `powershell.exe` in System32 began to win over a `powershell.exe` that appears earlier on PATH.